**We can't migrate off Claude Opus 4.5 until next quarter, and the bill stings. What levers lower it in the meantime, and is there a catch?**

Two discounts apply to the base price of $5 input and $25 output per million tokens (MTok). Sending requests through the Batch API takes 50% off both input and output. Reading from the prompt cache costs $0.50 / MTok, compared with $5 / MTok for base input.

The catch is on the write side of prompt caching. Putting content into the cache costs more than ordinary input: $6.25 / MTok for the 5-minute cache and $10 / MTok for the 1-hour cache. Check your migration date as well, because Claude Opus 4.5 is deprecated and retires on January 22, 2027.